The LSEG plugin for Claude is designed for four kinds of financial professional: analysts, portfolio managers, traders and strategists. Its marketplace listing attaches a condition to that audience, which is that they hold active LSEG data entitlements, meaning current rights to use LSEG's data. The plugin brings LSEG's market data and analytics into Claude for these users.